"Prompting Claude Opus 4.8" is an Anthropic guide with six topics: response length, effort and thinking-depth calibration, tool use triggering, literal instruction following, subagent control, and design and frontend defaults. Five of those six also make up "Prompting Claude Sonnet 5," which presents them as differences from Claude Sonnet 4.6. Subagent control is the one Opus 4.8 topic that the Sonnet 5 list leaves out.